An application that asks Claude to produce entire files may want the file text to arrive while it is being generated. On the Claude API, one boolean in the Python tool definition arranges that:

```python
tools = [{
    "name": "write_file",
    "description": "Write text to a file at the given path",
    "eager_input_streaming": True,
    "input_schema": {
        "type": "object",
        "properties": {"path": {"type": "string"}, "contents": {"type": "string"}},
        "required": ["path", "contents"],
    },
}]
```

There is a cost: the server no longer validates the streamed input. Declaring `path` and `contents` as required strings therefore guarantees nothing about what arrives, and checking becomes the client's job whenever `eager_input_streaming` is `True`.